**Q: New admin here. What actually happens when our Claude plugin marketplace syncs from GitHub, and will a broken commit wipe everyone's plugins?**

A failed sync doesn't remove anything: members keep the last synced version of each plugin. For an organization plugin marketplace on a Claude Team or Enterprise plan, Claude Cowork begins a sync by checking the repository's newest commit against the one it last synced. If they match, it skips the sync. If there are changes, Cowork reads the manifest, validates every plugin, and brings the marketplace's plugins in line with what the repo currently contains. That can take as long as 30 minutes, depending on how many plugins there are. When a sync fails, read the failure message, correct the problem in the repo, and click "Re-sync" on the marketplace.